**Q: Someone told me "Building with the Claude API" has nothing on Claude Code or agents, so I'd need a different course. True?**

No, the Claude Academy course covers both near its end. The module on Anthropic apps (Claude Code and computer use) has lessons on Claude Code setup, Claude Code in action and enhancements with MCP servers, where MCP is the Model Context Protocol. The next module, "Agents and workflows", teaches three workflow patterns: parallelization, chaining and routing. It then covers agents and tools, environment inspection and a lesson titled "Workflows vs agents". That module ends with its own quiz, and the course's final assessment follows.